The `browser-use-demo` quickstart, Anthropic's Playwright-based browser automation demo for Claude, has three prerequisites: Docker, Docker Compose and an Anthropic API key. Setup starts by cloning the `claude-quickstarts` repository and entering the demo's directory. The example environment file is then copied to `.env`, and the key is added there as `ANTHROPIC_API_KEY`.

```bash
git clone https://github.com/anthropics/claude-quickstarts.git
cd claude-quickstarts/browser-use-demo
cp .env.example .env
# Edit .env file and add your ANTHROPIC_API_KEY
```